A person working in Claude may want to locate a project in their Hex workspace, or to get an answer to a question from the Hex agent. Both tasks are covered by a single marketplace plugin that connects Claude to that workspace. Finding projects and answering questions through the agent are the two uses its listing names, and the plugin is simply called Hex.